A Windows program that hangs forever after joining a Zoom Video SDK session may be waiting in a loop like `while (!g_joined) { Sleep(100); }`. Sleeping retrieves nothing from the thread's message queue, and the SDK's callbacks run only when those messages are processed. The callbacks therefore never fire and the loop keeps waiting. The Zoom plugin for Claude covers this case in `windows-message-loop.md` under the heading "Mistake 1: No Message Loop At All".